The plugin-settings skill in the plugin-dev plugin (anthropics/claude-plugins-official) advises Claude Code plugins to provide sensible defaults when their settings file doesn't exist. In its example, `STATE_FILE` is the path of the settings file, such as `.claude/my-plugin.local.md`. When no file is found, the script sets `ENABLED=true` and `MODE=standard`; otherwise it reads values from the file.

```bash
if [[ ! -f "$STATE_FILE" ]]; then
  # Use defaults
  ENABLED=true
  MODE=standard
else
  # Read from file
  # ...
fi
```